A Ruby developer watches Claude wait on slow work in VS Code and would rather let it continue out of the way. He has seen a control for this but can't tell when it should show up.

The control is the **Run in background** action in the Claude Code VS Code extension, and its timing depends on what Claude is waiting for. For a subagent, an agent that Claude spawned from the main conversation, the action appears as soon as Claude starts waiting for it. Under a command, it appears after about two seconds, so a command that has only just started won't show it yet.

He should also expect that, by default in VS Code, most subagents don't show **Run in background** at all.